# Which Get Skill Request Fits Your Platform?

Get Skill, the beta Claude API endpoint `GET /v1/skills/{skill_id}`, has example requests for four platforms: the Claude API (`api.anthropic.com`), Claude Platform on AWS, Google Cloud (Anthropic managed) and Microsoft Foundry. All four examples send `anthropic-version: 2026-10-21`. They differ in host, path prefix and credentials.

**If you call Anthropic directly,** use the host `api.anthropic.com` with your API key in an `Authorization: Bearer` header.

**If you use Claude Platform on AWS,** sign the request with SigV4 (curl's `--aws-sigv4` option), supply AWS credentials and a session token, and name the workspace in a header:

```bash
curl https://aws-external-anthropic.$AWS_REGION.api.aws/v1/skills/$SKILL_ID \
    -H 'anthropic-version: 2026-10-21' \
    --aws-sigv4 "aws:amz:$AWS_REGION:aws-external-anthropic" \
    --user "$AWS_ACCESS_KEY_ID:$AWS_SECRET_ACCESS_KEY" \
    -H "x-amz-security-token: $AWS_SESSION_TOKEN" \
    -H "anthropic-workspace-id: $ANTHROPIC_AWS_WORKSPACE_ID"
```

**If you use Google Cloud (Anthropic managed),** put the project and the workspace ID in the URL path, and use a gcloud access token as the bearer token:

```bash
curl https://claude.googleapis.com/v1/projects/$ANTHROPIC_GOOGLE_CLOUD_PROJECT/locations/global/workspaces/$ANTHROPIC_GOOGLE_CLOUD_WORKSPACE_ID/invoke/v1/skills/$SKILL_ID \
    -H 'anthropic-version: 2026-10-21' \
    -H "Authorization: Bearer $(gcloud auth application-default print-access-token)"
```

**If you use Microsoft Foundry,** address your Foundry resource under its `/anthropic` path and authenticate with an `api-key` header:

```bash
curl https://$ANTHROPIC_FOUNDRY_RESOURCE.services.ai.azure.com/anthropic/v1/skills/$SKILL_ID \
    -H 'anthropic-version: 2026-10-21' \
    -H "api-key: $ANTHROPIC_FOUNDRY_API_KEY"
```

The workspace is the detail that is easiest to confuse. The AWS request carries it in the `anthropic-workspace-id` header, the Google Cloud request carries it in the URL, and the Claude API and Microsoft Foundry examples don't include one. Every URL ends in `/v1/skills/$SKILL_ID`.